**A half-finished list can shut colleagues out**

An admin enters the main office range, saves, and plans to add the other networks tomorrow. In the meantime, everyone on those other networks has lost the Claude Console and the covered API endpoints, because the restriction spans the whole organization. Avoiding this means having every network's outbound public IPv4 and IPv6 addresses or ranges in hand first, with caution about home and mobile addresses, which can change unannounced. An organization admin then enters the full set before saving the IP allowlist (beta).